**What `models->retrieve()` tells you about context size (PHP)**

`retrieve()` on `$client->models` takes a model ID and fetches that single model through the Claude API PHP SDK. The result carries a property called `maxInputTokens`, and that value is the model's context window. No listing or paging is involved, since the call targets exactly one model.

```php
$model = $client->models->retrieve('claude-opus-5-6');
echo $model->maxInputTokens, "\n";
```